HTTP 403 with "request blocked: this credential's allowed hosts include its own token endpoint; an admin must remove the token endpoint's host from the allowed hosts" comes from an authorization server connection in Claude Tag's federated agent access. The token endpoint is where the server issues access tokens. The error means the connection's allowed hosts cover that endpoint's host, as `*.example.com` covers `auth.example.com`, while the connection lists no allowed API paths. Claude's requests with this connection are all refused until an admin corrects it, because the access token must never go back to the server that issued it.